**Second attempt at issuing from our new CA on Helm. The steps say to record `certificates.caSecret`, so do I update my notes with the current value?**

Leave your notes alone. On a Claude Enterprise MCP tunnel with your own certificate authority (CA), the first attempt already changed `certificates.caSecret`, so the name you recorded then is the old Secret's name. Don't overwrite it.

When `openssl verify` doesn't print `OK` for the new certificate, revoke nothing, correct any setup error, and repeat the issuing step. Once the check passes and the deployment restarts, wait for the rollout to end and confirm that this command lists no old pod:

```bash
kubectl -n mcp-tunnel get pods -l app.kubernetes.io/component=gateway
```

Any unused new Secret left over from the repeated step is deleted at the end, along with the old one.